**Q: If I already have someone's user ID, I can fetch just that one member from Anthropic's organization API, right?**

Yes. The Get User endpoint of Anthropic's organization API retrieves a member of the organization by user ID. Put the ID into the path and send a GET request:

```
GET /v1/organizations/users/{user_id}
```

Pay attention to the method, because the same path serves two other operations in the Users API. A POST to `/v1/organizations/users/{user_id}` is Update User, which changes the member's organization role, and a DELETE is Remove User, which removes the member from the organization. GET is the method that retrieves the member.